# Choosing a Method on `client.Beta.UserProfiles` (Anthropic Go SDK)

The beta user profile methods in the Anthropic Go SDK all take a `context.Context` first and return a result with an `error`. Match the need to the call. In each case `userProfileID` is a string that identifies one profile.

**You need a new profile.** Call `New` with `anthropic.BetaUserProfileNewParams`. The request is POST /v1/user_profiles.

**You have an ID and want that profile.** `Get` takes `userProfileID` and `anthropic.BetaUserProfileGetParams` and sends GET /v1/user_profiles/{user_profile_id}.

**An existing profile has to change.** `Update` takes `userProfileID` and `anthropic.BetaUserProfileUpdateParams`. Its verb is POST, sent to /v1/user_profiles/{user_profile_id}. `New`, `Get` and `Update` share one return type, `*anthropic.BetaUserProfile`.

**You want many profiles rather than one.** `List` accepts `anthropic.BetaUserProfileListParams` with no ID, calls GET /v1/user_profiles and returns `*pagination.PageCursor[anthropic.BetaUserProfile]`.

**The profile should be removed.** `Delete` with `userProfileID` and `anthropic.BetaUserProfileDeleteParams` issues DELETE /v1/user_profiles/{user_profile_id}. The result is `*anthropic.BetaDeletedUserProfile`.

**You need a URL for the profile.** Two calls create URLs, and they sit at different levels of the client:

- An enrollment URL comes from `client.Beta.UserProfiles.NewEnrollmentURL`, given `userProfileID` and `anthropic.BetaUserProfileNewEnrollmentURLParams`. It posts to /v1/user_profiles/{user_profile_id}/enrollment_url and returns `*anthropic.BetaUserProfileEnrollmentURL`.
- An action URL comes from the nested `client.Beta.UserProfiles.ActionURLs.New`, given `userProfileID` and `anthropic.BetaUserProfileActionURLNewParams`. It posts to /v1/user_profiles/{user_profile_id}/action_urls and returns `*anthropic.BetaUserProfileActionURL`.